**Why the assistant doesn't know the office handbook**

A developer at a property-management firm asks Claude about the firm's pet policy and gets no useful answer. She had assumed that anything a language model "knows" sits in one pool, and she wonders where her company's text would go.

There are two separate things. One is the large corpus of data that the model was trained on. The other is the context window: the amount of text a language model can look back on and reference while it generates new text. The context window works as the model's "working memory."

For her Claude API application, the handbook belongs in that working memory. She can place the pet policy text in the prompt next to the tenant's question, so the model is able to reference it while writing the reply.